**The default branches of policy-diff's next-steps decision tree**

The next-steps decision tree is the list of options that closes the output of policy-diff, the skill in Anthropic's claude-for-legal regulatory-legal plugin that diffs a regulatory change against a policy library. It has five default branches:

- draft the X
- escalate
- get more facts
- watch and wait
- something else

The skill calls these branches "a starting point, not a lock-in." Claude is told to customize the options to what the skill just produced, meaning the particular diff it has completed.